`draft-poptin-campaign` is a skill in Email Campaigns - Automations.app, a Claude marketplace plugin for Poptin email campaigns. It creates or edits a draft of a Poptin newsletter, promotion or announcement, using verified sender details. The skill's description ends with an instruction about the campaign: "never send it as part of drafting." Writing the draft and sending it are therefore kept apart.